Cowork has two `product_surface` values in the Compliance API, where `product_surface` identifies the product behind a session. `cowork` marks Cowork in Claude Desktop on the user's machine and comes from the local session endpoints. `cowork_remote` marks Cowork in the cloud, in Anthropic-managed environments, and comes from the remote session endpoints; it includes sessions started on claude.ai web or mobile and cloud runs of Cowork scheduled tasks. Coverage is stable for both, and the endpoints serve Claude Enterprise organizations only.